`.addBeta("output-300k-2026-03-24")` in the Claude Java SDK enables a beta for Message Batches, the asynchronous way to run Messages API requests. On supported models it raises the cap on `max_tokens`, a request's output limit, to 300,000. Claude Opus 5.6 and Claude Sonnet 5.6 are not among the supported models. The call belongs on the outer beta `BatchCreateParams` builder used with `client.beta().messages().batches()`.

```java
import com.anthropic.models.beta.messages.batches.BatchCreateParams;

BatchCreateParams params = BatchCreateParams.builder()
    .addBeta("output-300k-2026-03-24")
    .addRequest(request)
    .build();
```